**Q: I thought the LogMeIn Resolve connector for Claude was read-only, just for looking up device info. It can't actually run anything on machines, can it?**

It is not read-only. According to its listing in the Claude marketplace, the connector can run scripts and Remote Execution jobs across the device fleet. Afterward, the technician can check their status without opening a separate console. The listing files this under automating busywork for IT teams. Limits still apply: the connector acts on behalf of the signed-in technician and stays within that user's existing permissions in LogMeIn Resolve. The listing distinguishes read actions, which never change data, from creates, updates and session actions, which are for the user to approve.